A `risk_detection.retention_age` under `672h` never takes effect as written in self-hosted Claude Managed Agents. This setting governs how long reviews and past checks from risk detection, which flags risky agent sessions, are kept. The outcome of a shorter value depends on `risk_detection.serve`, the setting for whether the server offers the feature:

- You set `serve: true` yourself: the server doesn't start.
- `serve` isn't set and the server offers risk detection: `672h` replaces your value, and data is still deleted.